A developer building an online tutoring site wants her page to react when a lesson starts being recorded or when the tutor puts slides on screen. Her site embeds meetings with the Zoom Meeting SDK Web Client View, the full-page interface driven by the global `ZoomMtg` object.

The Client View skill in the partner-built Zoom plugin for Claude lists three events for this. Each is subscribed to with `ZoomMtg.inMeetingServiceListener`, which takes an event name and a callback. `onRecordingChange` reports recording status, `onShareContentChange` reports share content, and `receiveSharingChannelReady` fires when the sharing channel is ready.

```javascript
ZoomMtg.inMeetingServiceListener('onRecordingChange', (data) => {
  console.log('Recording status:', data);
});

ZoomMtg.inMeetingServiceListener('onShareContentChange', (data) => {
  console.log('Share content:', data);
});

ZoomMtg.inMeetingServiceListener('receiveSharingChannelReady', (data) => {
  console.log('Sharing channel ready:', data);
});
```

The third name begins with `receive`, whereas the other two begin with `on`.